**Quick check before I write timestamps into an ASM file: it's ISO 8601, correct?**

Correct. The Allotrope Simple Model (ASM), a JSON-based standard for representing laboratory instrument data, writes dates and times in ISO 8601 format. The example given by the ASM schema overview in the instrument-data-to-allotrope skill of Anthropic's bio-research plugin is:

```
2024-01-15T10:30:00Z
```

In that string the date comes first as year, month and day, a `T` separates it from the time 10:30:00, and a `Z` closes it. The overview lists date formats among its common issues with ASM conversion, next to missing fields and unit variations.